A developer portal runs its own search over API documentation and pastes the top hits into the prompt as raw text. Claude answers from them, but the portal cannot tell which hit backed a statement, so it cannot link readers to the right page.

The Anthropic C# SDK has a content block made for such hits, `SearchResultBlockParam`. It carries a `Source` (here the page address), a `Title`, the hit's text in `Content`, and a `Citations` setting. It goes in the user message's `List<ContentBlockParam>` beside the question:

```csharp
Content = new List<ContentBlockParam>
{
    new SearchResultBlockParam
    {
        Source = "https://docs.example.com/api",
        Title = "API Reference",
        Content = [new() { Text = "Rate limit: 1000 requests per hour." }],
        Citations = new() { Enabled = true },
    },
    new TextBlockParam { Text = "What is the rate limit?" },
},
```

Citations to this block return as `CitationsSearchResultLocation`. Its `CitedText` gives the quoted passage, and its `Source` gives the portal the link to display.